Destination headers hold the credentials, such as an observability platform's API key, that the Claude API sends along with OpenTelemetry spans. When a job rotates those credentials on the Claude API platform, it should authenticate with an `org:admin` token for a service account that has the admin role, and not with an API key. A refused key leaves the telemetry destination unchanged, still holding its old credentials. Deliveries then fail as soon as the observability platform revokes those old values.